When an adverse event falls outside the grading system a protocol has defined, it can still be described as Mild, Moderate or Severe. An event needing little or no treatment and leaving daily activities undisturbed is Mild. One causing a low level of inconvenience or concern with therapeutic measures, and perhaps some interference with functioning, is Moderate. Severe applies when usual daily activity is interrupted and systemic drug therapy or other treatment may be required; such events are usually potentially life-threatening or incapacitating. This customizable scale is example text in the NIH/FDA protocol template within Anthropic's clinical-trial-protocol skill (anthropics/healthcare repository).